**Can the Music Generator plugin for Claude make a song if I just describe the mood I want, like "sad piano at night"?**

No. Music Generator, a plugin listed in the Claude marketplace, does not use a text-to-music model, so a written description of a mood is not what it works from. Its listing describes it as a chord arranger. You supply explicit MIDI notes, meaning the actual notes to be played, and it turns them into an instrumental audio file with the instrument you have chosen. It arranges only the notes you give it. The finished file is saved in your MegaScenes library.